A ferry operator's timetable agent had its cancel-sailing tool switched off for a year. Last week a developer sent a short update containing only the one tool setting she wanted to change, and the cancel tool became usable again.

In Claude Managed Agents on Amazon Bedrock (beta), an update replaces the agent's `tools` (C#, Go: `Tools`). Inside each toolset, `configs` (C#, Go: `Configs`) holds the per-tool entries, and an entry left out of the request is dropped. Its tool then follows the toolset's settings, including whether it's enabled. Her short update omitted the entry that disabled the cancel tool, so the tool took on the toolset's enabled state.

The safe procedure is to read the agent, make the change within what comes back, and send everything in `tools` that should be kept. For the ferry operator, that includes restoring the entry that turns the cancel-sailing tool off.